Which parameters matter most, what anchors them, and how far they shift the probability of success (PTS) are each recorded in their own field. The 8-15 parameters that move PTS most or carry the main judgement calls get `is_key` set to true. Between 1 and 6 `{source, finding, citation}` objects, drawn from `basis`/`sources` in `params.json` with citations copied exactly, form `evidence`. PTS at the parameter's 10th and 90th percentile fills `sensitivity`, taken from the `results.json` tornado or left null when unavailable. The file is `parameter_metadata.json`, from the Clinical Trial Forecast skill's `sim_finalize` prompt in anthropics/life-sciences.